**Missing Purview answers in a chat export**

Some uploads come back from Anthropic's Compliance API with no information about their Microsoft Purview sensitivity labels. For project files this happens every time. For other files it happens whenever an answer is unavailable, for example when the upload took place before Anthropic enabled the field for that organization. In each of these cases the Get chat messages endpoint (`GET /v1/compliance/apps/chats/{claude_chat_id}/messages`) returns null, meaning "no answer available", in the uploaded file's `purview_sensitivity_labels` field.